**Glossary: identities and issuers in Claude Managed Agents grants**

These terms apply to teams whose OAuth authorization server accepts workload authorization grants, a beta feature of Claude Managed Agents that is available by request.

**Workload authorization grant.** A short-lived JSON Web Token (JWT) identifying one agent and its organization. Its format is based on the draft specification `draft-carleton-workload-authz-grant`. Tokens from Claude Tag are not in this format and do not pass the same checks.

**Customer.** The organization that runs the agents.

**Customer issuer.** An Anthropic URL that identifies a customer. It begins with `https://identity.anthropic.com/issuers/`. You set up trust in it once per customer: obtain the URL from the customer over a channel that lets you confirm who they are, check the prefix, and save the whole URL against that customer's account or accounts.

**Your server's issuer.** The URL that identifies your own authorization server, such as `https://auth.example.com`. It is a separate value from the customer issuer: one names the organization behind the agent, and the other names you.

**`iss`.** The grant claim that carries the customer issuer. It has to be an exact match for a customer issuer you stored. The prefix check belongs to onboarding and does not replace this comparison.

**`tenant`.** A claim you can consider requiring to match the same customer. Claude Managed Agents gives every customer a unique issuer URL. Some other issuers, however, serve many customers from one URL and tell them apart by `tenant`.